**The three middle-office seats compared**

Anthropic's guide "The AI investment firm" describes a new operating model for ten seats, meaning functions at a financial firm. Risk management, compliance and legal, and operations form the middle office. The front office holds four seats (research and diligence, quantitative research, portfolio management and deals, and trading and execution), and the back office holds three (fund finance and treasury, investor relations, and engineering, data, and security).

For the middle office, the guide splits the work as follows.

| Seat | Claude takes on | Stays with the team |
|---|---|---|
| Risk management | Daily commentary, breach notes, scenarios | Which risks matter, when to escalate |
| Compliance and legal | Alert case prep, first-pass reviews | The call on each case, negotiation |
| Operations | Break investigation, inboxes, statement checks | Which breaks matter |

Risk management and operations reserve a similar question for people. In risk, Claude produces the daily commentary, breach notes and scenarios, and the team decides which risks matter. In operations, Claude investigates breaks, works through inboxes and checks statements, and the team decides which breaks matter. The risk team keeps a second decision as well, which is when to escalate, whereas the operations row lists only one item for the team.

Compliance and legal is worded differently. Both of Claude's tasks are named as early steps: preparing alert cases and doing first-pass reviews. Anthropic's guide leaves the call on each case with the team, together with negotiation.